`client.beta.environments` manages environments in the beta namespace of the Anthropic Python SDK. A `BetaEnvironment` is returned by `create(**params)` (POST /v1/environments), `retrieve(environment_id)` (GET /v1/environments/{environment_id}), `update(environment_id, **params)` (POST /v1/environments/{environment_id}) and `archive(environment_id)` (POST /v1/environments/{environment_id}/archive). `list(**params)` sends GET /v1/environments and returns `SyncPageCursor[BetaEnvironment]`. `delete(environment_id)` sends DELETE /v1/environments/{environment_id} and returns `BetaEnvironmentDeleteResponse`.

```python
env = client.beta.environments.create(**params)
env = client.beta.environments.retrieve(environment_id)
env = client.beta.environments.update(environment_id, **params)
env = client.beta.environments.archive(environment_id)
envs = client.beta.environments.list()
deleted = client.beta.environments.delete(environment_id)
```